**Worked example: one champion move through the Common Room watchlist skill**

Suppose a seller asks which champions changed jobs. The request triggers the watchlist skill of the partner-built Common Room plugin in anthropics/knowledge-work-plugins. This hypothetical case follows one contact.

The contact turns up in the `memberJobChangedAt` results, with the old employer in `previousCompany` and the new one in `currentCompany`. The skill retains the name, previous company, new company and domain, new title and `jobChangeDate`. A different title on its own would not have counted, because Claude is instructed never to infer a move from a title alone.

Next comes the new employer. Were it missing from Common Room, the skill would look for it in Prospector with a `ProspectorCompany` query, `groupWebsite` `eq` the domain from `currentCompany`, asking for `description`, `employees`, `revenueRange`, `subIndustry`, `technologies` and `location`. Here it is already in Common Room, so the check covers owner, segments, customer status and any open opportunity. It finds an open opportunity.

Fit is rated Strong, Possible or Poor, judged against the company context (what the seller's company sells and who it sells to, its ICP) and the seniority of the new title. The rating comes with the names of the fields that decided it.

The open opportunity settles the next step. For a move to a customer or to an account with an open opportunity, the skill says to tell the owner and to start no sequence without them.

With the seller's approval, commonroom_update_object updates the champion's title and company. The account the champion left receives a note through commonroom_create_object (objectType Note, organizationId), limited to what the data shows and carrying dates.